The ticket in front of Luis looks trivial: make the order lookup return a different status code when an order is missing. It is a one-line edit, and he wonders whether such a small change deserves any special handling from his coding agent.

In the Postman plugin for Claude, api-engineer is meant for exactly this, and the size of the edit does not exempt it. It is for adding or changing the behavior of an HTTP API that a service exposes, "however small the code edit." The examples given for such behavior are an endpoint, its request or response shape, status codes, auth and limits. Luis's single line changes a status code, so it falls within that scope, just as a new endpoint or a changed auth rule on his service would.